**A bare interrupt is not a primary-only stop (Claude Managed Agents)**

*"Reviewing a teammate's PR. The comment says: 'no thread ID, so this only hits the main thread and the subagents carry on.' Should I approve it?"*

The comment is wrong. In a Claude Managed Agents (beta) multiagent session, a `user.interrupt` sent without `session_thread_id` interrupts every non-archived thread, so the subagent threads stop along with the primary one. Targeting a single thread requires passing its `session_thread_id`.

Naming the primary thread has a caveat of its own when dynamic workflows are on. In that setup, an interrupt that names the primary thread affects open workflow runs and their threads exactly as an interrupt with no `session_thread_id` does. Swapping in the primary thread's ID therefore does not shield open runs from the interrupt.